**Email matched account A, they logged in to account B**

*Edge case from testing our Claude connector sign-up. Claude's sign-in gave an email that matches account A, so we asked for a login. The tester entered credentials for account B. Link B?*

Don't link it. In this beta flow, when the email address from the Claude sign-in matches an existing account that needs a login first, the link is made only if the person logs in to that matching account, A in your example. Once they do, link it and continue at your permission screen, where they allow Claude access. A login to any other account must not produce a link.

While you ask for the new login, keep Claude's saved authorization request.